# How to handle third-party font and library hosts for Claude artifacts

Artifacts in Claude Desktop and claude.ai can request fonts and JavaScript libraries from hosts outside Anthropic. Follow these steps when setting proxy or firewall policy for them.

**1. List the font hosts.** When an artifact uses a Google Fonts typeface, it contacts two hosts:

- `fonts.googleapis.com`
- `fonts.gstatic.com`

**2. List the library hosts.** Libraries such as React or a charting package can come from these six hosts, and artifacts load them from no other external host:

- `cdnjs.cloudflare.com`
- `cdn.jsdelivr.net`
- `cdn.tailwindcss.com`
- `code.jquery.com`
- `unpkg.com`
- `cdn.plot.ly`

**3. Weigh the cost of blocking each group.** The font hosts are optional, and blocking them means artifacts are drawn in fallback typefaces. Blocking the library hosts costs more: any part of an artifact built on a library doesn't work, because a library, unlike a font, has no fallback.

**4. Choose the blocking behavior.** A fast rejection refuses a request right away, whereas a silent drop discards it without a response. For `fonts.googleapis.com` and `fonts.gstatic.com`, use a fast rejection so that the font request fails immediately and doesn't hold up the page's first render.

**5. Treat blocked library hosts the same way.** Configure a fast rejection for any of the six hosts you deny, so that the library request fails at once. The rejection changes how quickly the failure occurs. It does not make the library-dependent parts of the artifact work.